A parking-garage operator's Java backend is pinned to an older Anthropic SDK release, and the next dependency upgrade is weeks away. The developer wants the server to evaluate the agent's tool calls now, yet finds no class for that setting.

The setting is the `auto` permission policy of Claude Managed Agents, and its typed form has minimum SDK versions:

| SDK | Minimum version |
|---|---|
| Go | 1.72.0 |
| Java | 2.63.0 |
| PHP | 0.48.0 |
| C# | 12.48.0 |

On an older release, the options are to upgrade or to build the request with cURL or `ant`. Python, TypeScript and Ruby take the shape `{"type": "auto"}` as an untyped dict, object literal or hash. Python and TypeScript type-check it only from the release that adds it, but the wire API accepts it regardless. In any language, calls found safe under `auto` run without human review.